If your application calls Claude on Amazon Bedrock and sends user profile IDs, the AWS account should be linked to your Anthropic organization. The same goes for the Google Cloud project when the IDs are sent from Claude Models on Google Cloud (Google managed). The feature for both is linked cloud accounts, in which an admin of the account proves to Anthropic, through the Verification Portal and a short cloud setup, that the account is yours.